Artifacts that Claude made are left out of the zip file that Claude Desktop exports in Claude for Government, apart from the output files Claude built them from. As a result, opening an artifact in a chat or task imported from the zip file shows an empty side panel. To get it back, ask Claude in that same chat or task to make the artifact again.